**Q: I thought Bonsai was only an invoicing app. Have I got that right?**

No, invoicing is one part of it. In its Claude marketplace listing, Bonsai describes itself as "the all-in-one CRM and business tool for freelancers, solopreneurs, and consultants." A CRM is a customer relationship management system, where client records are kept. According to Bonsai, the product puts clients, proposals, projects, time and invoices in one place, so that a user doesn't need a separate app for each. The audience it names is freelancers, solopreneurs (people who run a business alone) and consultants.